**The Zoom plugin's advice on requesting scopes**

The authentication-flows guide in the partner-built Zoom plugin for Claude states a best practice for Zoom OAuth scopes, the permissions such as `meeting:read` or `user:read` that an app asks for: "Request only the scopes you need." The guide gives two reasons. A shorter list of scopes causes less friction for users, and it leads to faster approval of the app.